`IMeetingVideoCtrlEvent`, the video event interface of the Zoom Meeting SDK, includes three callbacks about video order, which the Zoom plugin's guide shows together. `onHostVideoOrderUpdated` fires when the host changes the order. `onLocalVideoOrderUpdated` reports a change to the user's personal arrangement. `onFollowHostVideoOrderChanged` receives a boolean, where true means the host's order is now being followed and false means the local order is in use.

```cpp
void onHostVideoOrderUpdated(IList<unsigned int>* orderList) override {}
void onLocalVideoOrderUpdated(IList<unsigned int>* localOrderList) override {}
void onFollowHostVideoOrderChanged(bool bFollow) override {}
```